Chunking strategies and post-processing are two items on the improvement list in the Claude Cookbook guide "Summarization with Claude" (August 7, 2024). A chunking strategy is a way of dividing a long document into pieces, and the guide recommends experimenting with different ones. Post-processing refers to steps applied after Claude has produced a summary, which the guide suggests implementing to enhance summary quality. Both belong to the iterative cycle that follows an evaluation.